At an insurance brokerage, every server update waits for a manager's sign-off, and restarts are scheduled by hand. Tomás, who runs the infrastructure, watches fixes sit for days and wonders whether the approval step still makes the company safer.

Anthropic's guidance in "Preparing your security program for AI-accelerated offense" recommends automating patch deployment and reboots, with one condition: do it where the risk of an automated update causing an outage is acceptable. Anthropic's reasoning is that "Manual approval steps add delay, and delay is now the primary risk."

Tomás may not need to build anything. Anthropic notes that most cloud and operating system vendors already ship patch automation, and that enabling it is often a simple configuration change. He can identify the servers where the outage risk is acceptable and turn on his vendor's automation for those.